When the person using an application should be the one who decides to invoke a server-provided template, the matching Model Context Protocol (MCP) primitive is the user-controlled one. Of the three building blocks that servers offer under the 2026-07-28 MCP specification, the interactive template triggered by a user's own choice is the Prompt, rather than a Resource or a Tool.